# Chat, agent or voice: comparing ways to fill the wait in a Claude product

Products built on the Claude API leave users waiting while the model thinks or calls tools. Some fillers come from the model's stream, chosen with the `display` field on the thinking configuration. Others come from the application's own code.

| Product | Filler | Comes from | Caveat |
|---|---|---|---|
| Chat UI | Readable summary of the thinking | `display` | Some models deliver it only after thinking ends, which covers none of the wait |
| Agent UI | Short progress notes between tool calls | `display` | Only some models write them |
| Agent UI | Status line naming the current tool | Application | None tied to `display` |
| Voice product | Brief spoken holding phrase as a tool call starts | Application | None tied to `display` |
| UI with long tool inputs | The input, shown as it is written | Eager input streaming | Invalid JSON is possible |

The two `display` rows vary by model, so the accepted values, supported models and defaults should be read from Anthropic's thinking documentation before either is chosen.

Application-side fillers cover the same gap from the other direction. A research agent whose model writes no progress notes can still print the name of the tool that it is running. A voice ordering line can say "let me check that" at the moment a lookup begins.

The last row, documented as fine-grained tool streaming, applies to user-defined tools. The application handles invalid JSON before running the tool, and it restricts anything shown early to actions that can be reversed.